**Asking a question with thinking and printing both parts**

A script that wants both the thinking and the final reply from Claude Opus 5.6 has two steps in the Claude API TypeScript SDK. First it sends a request with adaptive thinking, summarized display and an effort level. Then it walks the returned blocks and narrows each by type, taking `block.text` from text blocks and `block.thinking` from thinking blocks. The call that starts it is `client.messages.create`.

```typescript
const response = await client.messages.create({
  model: "claude-opus-5-6",
  max_tokens: 16000,
  thinking: { type: "adaptive", display: "summarized" },
  output_config: { effort: "high" },
  messages: [{ role: "user", content: "How many minutes are in 9 days?" }],
});

for (const block of response.content) {
  if (block.type === "text") console.log("Answer:", block.text);
  else if (block.type === "thinking") console.log("Reasoning:", block.thinking);
}
```